**What every built-in role can do in Claude**

Starting a chat, editing a chat or working in a project requires no particular built-in role on a Claude Team or Enterprise plan. A User has the same access here as an Admin, an Owner or the Primary Owner. The same holds for the new version of projects (beta), provided that it has been turned on. These permissions, shared by all four roles, are grouped under the name chat controls.